Prompt caching gives Claude API users two benefits and comes with one central condition. Requests that use cached content execute more quickly, and the cached portions of those requests cost less. The condition is repetition: the feature is beneficial only when the same content is sent repeatedly. An application whose prompts share no content from one request to the next has nothing to reuse and therefore sees neither benefit.